**Core Maintainers and group leadership lists in MCP**

Core Maintainers of the Model Context Protocol (MCP) reserve the right to modify the list of Facilitators and Maintainers for any Working Group or Interest Group at any time. A Facilitator is an informal, self-nominated role that shepherds a group, and a Maintainer is an official representative from the MCP steering group. The right is stated in SEP-1302, a Final proposal created on 2025-08-05 and preserved as a historical record.